Two sampling mistakes produce a 400 error when OpenAI SDK code calls Claude through Anthropic's compatibility layer, and both involve `top_p`. The first is combining it with `temperature` in one request. The second applies to Claude Mythos Preview and to Claude 4.7 and later models, which accept only the default of `0.99`; dropping the field avoids the error. The layer itself hands the `top_p` value on to the model.